`rbac_group`, as a `source` value in the Spend Limits API, means that a Claude Enterprise member's limit was inherited from their group. Such a group spend limit is a default applied to each member separately. It is not a pooled budget: the check compares the limit with the individual member's own spend, and what other people in the group have spent does not count against it. Members inherit at this level only when they have no per-user override and the organization uses group-based limits.